**Can someone show what a tenant-isolated `query()` call looks like in the Claude Agent SDK, in both languages?**

Combine four options: a per-tenant working directory, empty setting sources, a per-tenant config directory, and auto memory disabled. Both directories must be paths that no other tenant can read.

```typescript
query({
  prompt,
  options: {
    cwd: tenantDir,
    settingSources: [],
    env: {
      ...process.env,
      CLAUDE_CONFIG_DIR: configDir,
      CLAUDE_CODE_DISABLE_AUTO_MEMORY: "1",
    },
  },
})
```

```python
query(
    prompt=prompt,
    options=ClaudeAgentOptions(
        cwd=tenant_dir,
        setting_sources=[],
        env={
            "CLAUDE_CONFIG_DIR": config_dir,
            "CLAUDE_CODE_DISABLE_AUTO_MEMORY": "1",
        },
    ),
)
```

TypeScript needs the `...process.env` spread because its `env` replaces the subprocess environment, while Python merges `env` onto the inherited one. Iterate over the result with `for await` or `async for`. Per-tenant egress rules and `SessionStore` locations are configured separately.